The key ARN is how Claude identifies an AWS KMS key for customer-managed encryption keys (CMEK), on Claude Platform and Claude Enterprise alike. Paste it into **KMS key ARN** in the dialog box and click **Add**. First, check that your key policy contains the value shown in that dialog box as **Organization ID for the key policy**. On Claude Enterprise, adding the key can't be undone, and the key can't be removed or replaced afterward.